Enterprise Frontier Safeguards (EFS, beta) on Claude Platform on AWS needs a bucket under **Safety Case and Transcript storage**, the setting for where your team's readable Transcripts and Safety Cases go. Fill it in even when the Claude Console labels it optional. With the setting empty, the save might fail, or Anthropic Human Review might stay on. Two situations call for your Anthropic account team: if the setting isn't shown, contact them before saving, and if your bucket is refused, contact them before connecting a different bucket.